To start a case analysis memo scaffold in Claude for Law School Clinics, the legal-clinic plugin in anthropics/claude-for-legal, a student types a single slash command. Naming a particular issue after it points the skill at that issue, but nothing has to be added, since the argument is optional. The command, which runs the plugin's `memo` skill, is written as follows:

```
/legal-clinic:memo
```